Imagine a claude.ai project that runs untagged for a while and then receives the cost code `CC-4410`. Its earlier spend stays without a value, and only what happens after tagging counts toward `CC-4410`. Edits and removals work likewise, with no retroactive effect. The rule behind this is that usage follows the value in place when it occurred, and it governs Claude Enterprise's beta reports by project tag in the Usage and Cost Analytics API.